**Does the cluster code make the command-line tool heavier?**

Wen builds Anthropic's `ant` CLI from source for her team's laptops. Browsing the anthropics/anthropic-cli repository, she spots a `sandboxes/` directory with a dispatcher and a Helm chart, and she worries that its dependencies now end up in every CLI build.

They do not. That directory contains the self-hosted sandbox code for Claude Managed Agents, and nothing in it changes the `ant` CLI. It is a Go module of its own, defined by `sandboxes/go.mod`, so its dependencies stay outside the CLI's module. The dispatcher, which gives each agent session its own sandbox, is a separate binary rather than a part of `ant`. Wen can keep building the CLI as before. If she later works with the sandbox code, everything under `sandboxes/` is licensed under the Apache License 2.0.